**Q: What exactly do I append to `messages` so a Claude API session changes effort but keeps its cached history?**

Append a system message whose content is an empty array and which carries the new setting, and leave the top-level effort setting as it was:

```json
{"role": "system", "content": [], "output_config": {"effort": ...}}
```

Fill in the effort level you want. The message sits after the cached prefix, so the earlier bytes are unchanged and prompt caching still matches them. Editing the top-level effort would invalidate the messages cache instead.

This is a beta. Send the header `mid-conversation-output-config-2026-07-01` and use a supporting model: Claude Fable 5.1 or 5.2, Claude Mythos 5.1 or 5.2, Claude Opus 5, 5.5 or 5.6, Claude Sonnet 5.5 or 5.6, or Claude Haiku 5.5 (thinking on only).